**Q: How does the `ai-readiness` skill decide a portfolio company is ready? I figured two out of three checks would be enough to get a green light.**

Two out of three is not enough. In the `ai-readiness` skill from Anthropic's anthropics/financial-services repository, three yes answers mean "Go", and any no means "Wait" with a note on what unblocks it. The three gate questions are:

1. **Is the data there?** The company must produce a clean input, such as a customer list, invoice feed or contract repository, without a 6-month data project first.
2. **Is there an owner?** This means someone on the management team who will drive it, not a sponsor who will "support" it.
3. **Can it be piloted in 30 days?** The pilot is one team, one workflow and off-the-shelf tooling.